`with` is a static constructor on value objects in the Anthropic PHP SDK for the Claude API. It takes named parameters and is the recommended way to initialize such an object. Builders are provided too, in which `new` creates the object and a method such as `withData` sets a value. For `Base64ImageSource`, the two forms are:

- Recommended: `Base64ImageSource::with(data: 'U3RhaW5sZXNzIHJvY2tz', ...)`, where `...` stands for further named parameters.
- Builder: `(new Base64ImageSource())->withData('U3RhaW5sZXNzIHJvY2tz')`